**Q:** My understanding of conversions in the Anthropic Rust SDK is that `TryFrom` validates and `from_raw` is how you skip validation on purpose. Have I got that right?

**A:** You have. The CLAUDE.md of anthropic-sdk-rust says that `TryFrom` checks, and that `from_raw` is the visible way not to. It adds a rule for `From`: such a conversion cannot fail and loses nothing, unless its docs list what it drops. One conversion is absent from the public API, because a stable request type and its beta copy have no public conversion between them.